The "Verify code" button finishes the creation of a new Claude account. When a person first signs up, Claude asks for a phone number from a supported location and sends a verification code to it by text message. The person types that code into the box and clicks "Verify code." This completes both phone verification and account creation, and the person can then start chatting with Claude.